Before approving a new tool, engineering manager Adaeze wants a plain list of what it covers. Her team's Zoom work is scattered: one developer is unsure which Zoom offering to use, another is sketching an integration, and a third has something broken in staging.

The Zoom Plugin, a Claude plugin in the anthropics/knowledge-work-plugins repository, lists primary capabilities that match all three. It helps choose the right Zoom surface for a use case. It plans Zoom integrations across REST APIs, SDKs, webhooks, OAuth and MCP. It debugs broken Zoom integrations. It also provides deep product-specific reference material under `skills/`. Adaeze's developers would reach these through entry skills: `skills/plan-zoom-product/SKILL.md` for the product choice, `skills/plan-zoom-integration/SKILL.md` for the plan and `skills/debug-zoom/SKILL.md` for the failure.